**When `claude --resume` won't open a running background session**

`claude --resume` in Claude Code doesn't open a still-running background session if agent view is turned off or the command line has any of the following:

- Piped or redirected input or output
- Flags that configure the session, such as `--permission-mode`, `--model`, or `--settings`
- Flags that read the output, such as `--output-format json` or `--json-schema`
- Flags that limit or rewind the run, such as `--max-turns` or `--max-budget-usd`

Claude Code then sends nothing, prints how to open or stop the running session, and exits with status 1.